"Make it look better" was the instruction that Devon, a freelance developer, kept adding when Claude built portfolio sites for his photographer clients. The results barely moved.

The Claude Cookbook's frontend aesthetics guide (October 2025, with example code that calls `claude-sonnet-5-5`) reports three prompting strategies that consistently produced better designs in its authors' experiments:

1. **Guide specific design dimensions.** Devon directs Claude's attention to typography, color, motion and backgrounds individually.
2. **Reference design inspirations.** He suggests sources such as IDE themes or cultural aesthetics, without being overly prescriptive about them.
3. **Call out common defaults.** He explicitly tells Claude to avoid its tendency toward generic choices.

These work because Claude already knows design principles, typography and color theory but plays safe unless encouraged otherwise. Devon replaces his single vague sentence with a short instruction for each dimension, an inspiration or two, and a list of defaults to skip.